Once an agent has written a program to send out many agents and merge what they return, something has to execute it. In Claude Managed Agents, the server does this, and it does so in the background. That execution is named a workflow run, and it is part of the dynamic workflows beta announced on October 9, 2026.